`actor.type` is the field to check first on the actor of a Claude Academy enrollment, a record in one course that the Admin API lists for Claude Enterprise organizations. Anthropic can add types of actor, so read other actor fields such as `user_id` or `email_address` only when the value is `user_actor`. In the Python SDK:

```python
client = anthropic.Anthropic()

enrollments = client.organization.academy.enrollments.list(
    order_by="updated_at", order="asc", limit=1000
)
for enrollment in enrollments:
    if enrollment.actor.type == "user_actor":
        print(enrollment.actor.user_id)
```